# Troubleshooting Turn and Spend Caps in the Claude Agent SDK

The Claude Agent SDK offers two limits: a turn cap (`maxTurns` in TypeScript, `max_turns` in Python) and a spend cap (`maxBudgetUsd` in TypeScript, `max_budget_usd` in Python). Neither applies unless you set it. "Streaming input" below refers to a session that receives a series of user messages, as opposed to one single-shot prompt.

**A run stopped early, and you need to know which limit fired.**
Read the subtype of the result message. `error_max_turns` points to the turn cap, and `error_max_budget_usd` points to the spend cap.

**Every new message in a streaming conversation ends with `error_max_budget_usd`.**
The session is still alive, but the budget total accumulates across messages. After spend has reached the cap, later messages in that conversation end with the same budget result. A `/clear` starts the budget over.

**A streaming session hit the turn cap, yet the next message ran.**
That is expected. With streaming input the session survives a cap result, and the max-turns count starts over.

**The TypeScript streaming loop threw at the end.**
In TypeScript, the loop throws when the last response ends in an error result, such as `error_max_turns`. Put the `for await` loop inside a try block so that your program continues past it.

**The session never started after the budget was set to `0`.**
The CLI refuses `0` as an invalid amount at startup. Leave the option unset to run without a spend cap.

**A turn cap of `0` did not stop anything.**
For the turn cap, `0` removes the limit, the same as omitting the option.